**The `mcp-tunnel` release and its routine upgrade command**

The `mcp-tunnel` Helm release runs a Claude Platform MCP tunnel (research preview) and is reconfigured by editing `values.yaml` and upgrading. Routes, replica count and NetworkPolicy settings all change this way:

```bash
helm upgrade mcp-tunnel \
  oci://us-docker.pkg.dev/anthropic-public-registry/charts/mcp-tunnel \
  --version 2.1.0 \
  -n mcp-tunnel \
  -f values.yaml
```

Include `--version` every time. An upgrade run without it can fetch a newer chart than the one you intended to use.